**Light and dark styling compared in the diff review template**

The playground skill's diff review template, part of the playground plugin in anthropics/claude-plugins-official, asks for both a light and a dark mode. The page-level colors differ as follows.

| Element | Light | Dark |
|---|---|---|
| Body background | #f6f8fa | #0d1117 |
| Body text | #1f2328 | #c9d1d9 |
| File card background | #ffffff | #161b22 |
| File card border | #d0d7de | #30363d |

Individual lines are styled by type. In the template's `diffData` array, each file object has a `file` path and `hunks`, each hunk has a `header` and `lines`, and each line has `type`, `oldNum`, `newNum` and `content`. Two sample lines show the shape, with a null `newNum` on the deletion and a null `oldNum` on the addition:

```javascript
{ type: "deletion", oldNum: 42, newNum: null, content: "removed line" },
{ type: "addition", oldNum: null, newNum: 42, content: "added line" },
```

The `type` values are `context`, `deletion` and `addition`. The styling rules add a fourth type, `hunk-header`, which uses the `@@` prefix that begins a hunk's header.

| Type | Prefix | Light background | Dark background | Light text | Dark text |
|---|---|---|---|---|---|
| `addition` | `+` | #dafbe1 | rgba(46,160,67,0.15) | #1a7f37 | #7ee787 |
| `deletion` | `-` | #ffebe9 | rgba(248,81,73,0.15) | #cf222e | #f85149 |
| `hunk-header` | `@@` | #ddf4ff | not given | #0969da | not given |

Additions are green, deletions are red and hunk headers are blue, with the hunk header colors listed for light mode only. A `context` line has a transparent background, default text color and a space as its prefix.